Some requests in a conference-planning agent fail with a 400 error that names an unresolved web search. Each time, the app had returned room availability from its own function and appended "Anything else to check?" to the same message.

The preceding Claude API response held a client `tool_use` block (a call the app runs) and a `server_tool_use` block with no result block yet (an unfinished call that the API runs). Text after the results ends the turn early, and for a server tool Claude called directly, the request then fails. Send only the client results, with the same `tools` array:

```json
{
  "role": "user",
  "content": [
    {
      "type": "tool_result",
      "tool_use_id": "toolu_01A09q90qw90lq917835lq9",
      "content": "Hall B is free on Friday"
    }
  ]
}
```

For a directly called server tool, the API runs it on that request, and the next response starts with its result block.